**Options when a custom tool takes ages**

*Q, terse:* Report-rendering tool is slow, Claude API agent waits on it. Fixes?

*A:* Begin in your own code. Cache the results of lookups that repeat, put a timeout on the tool, and, where the task allows it, move the slow tool off the critical path (the chain of steps that the finish time depends on). For a slow custom tool there is also the async tools feature. With it, your application answers the tool call right away, and Claude keeps working on the task while the rendering is still in progress.